`fetchOptions` works at two levels in the Anthropic TypeScript SDK (`@anthropic-ai/sdk`). It is an object of custom `RequestInit` options for `fetch`, and you can provide it when you create the client or when you make a request. The client-level form looks like this:

```typescript
const client = new Anthropic({
  fetchOptions: {
    // `RequestInit` options
  }
});
```

If a request supplies its own `fetchOptions` as well, the request-specific options override the client's.